**Three check-ins per goal while idle**

Three is the maximum number of check-ins that an idle Claude Code session starts on long-running background work, and the count is per goal. Once the user sends another message, a further three are allowed. This limit belongs to the `/goal` command and was introduced as a change in Claude Code 2.1.246.